To have Python requests to the Claude Managed Agents beta on Amazon Bedrock signed with AWS credentials, leave `AWS_BEARER_TOKEN_BEDROCK` unset. The credentials should belong to an IAM role, and `AWS_REGION` should name a region where Claude Managed Agents is available. With that in place, the client can be built without arguments, since the default AWS credential chain is how it finds credentials. The class that does this is `AnthropicBedrock`:

```python
from anthropic import AnthropicBedrock

client = AnthropicBedrock()
```